**Q: Writing a thin HTTP wrapper. Which headers does Claude's Get a Model call take, and what types are they?**

The Claude API's beta Get a Model endpoint (`GET /v1/models/{model_id}`) defines three header parameters, and all three are optional:

- `anthropic-version` is a string.
- `anthropic-beta` is an array of `AnthropicBeta` values.
- `anthropic-workspace-id` is a string.

Only `anthropic-beta` is an array, so model it differently from the other two in your wrapper. The curl examples for the endpoint send `anthropic-version: 2026-10-21`, and the Claude Platform on AWS example also sends `anthropic-workspace-id`. Credentials travel separately from these three: the direct API example passes `Authorization: Bearer $ANTHROPIC_API_KEY`.